Before a negotiation, it helps to see every proposed change to a contract at once and to know which points deserve the hardest push and which allow flexibility. Claude can reformat its contract edits for that purpose. For each item it sets the other side's original wording beside the requested change and the effect on the business, sorted by priority. To get this, ask Claude in a follow-up prompt for a comparison table.